**Anatomy of a `"type": "custom"` entry with a policy (Python)**

A `"type": "custom"` entry in the `tools` list defines a custom tool for a Claude Managed Agents (beta) agent. Its keys are siblings: `name`, `description`, `input_schema` and `permission_policy` all sit at one level. Your application must act on each call's outcome before you set a policy this way.

```python
agent = client.beta.agents.create(
    name="Support Agent",
    model="claude-opus-5-6",
    tools=[
        {
            "type": "custom",
            "name": "add_ticket_note",
            "description": "Add an internal note to one support ticket and return the note ID.",
            "input_schema": {
                "type": "object",
                "properties": {
                    "ticket_id": {"type": "string"},
                    "note": {"type": "string"},
                },
                "required": ["ticket_id", "note"],
            },
            "permission_policy": {"type": "auto"},
        },
    ],
)
```